**Q: I assume every basic Zoom whiteboard operation (get, list, create, update, delete) comes in both a plain scope and an `:admin` scope?**

Three of the five do. In the granular OAuth scopes reference of the Zoom plugin in Anthropic's knowledge-work-plugins repository, getting a whiteboard uses `whiteboard:read:whiteboard`, deleting one uses `whiteboard:delete:whiteboard`, and listing all whiteboards uses `whiteboard:read:list_whiteboards`, each also with an `:admin` variant. The other two are listed in a single form, and in opposite directions. "Create a new whiteboard" has only the unsuffixed scope, while "Update whiteboard basic information" has only the `:admin` one:

```
whiteboard:write:whiteboard
whiteboard:update:whiteboard:admin
```